**Should `.gitignore` and `node_modules` show up when Claude lists its memory directory?**

Leave both out. For a memory tool `view` on a directory, the recommended listing excludes hidden items (files starting with `.`) and `node_modules`, and it goes up to 2 levels deep. Every entry gets its own line holding a human-readable size such as `5.5K` or `1.2M`, a tab character, and the path. A header line comes first:

```text
Here're the files and directories up to 2 levels deep in {path}, excluding hidden items and node_modules:
{size}\t{path}
{size}\t{path}/{filename1}
{size}\t{path}/{filename2}
```

Here `\t` stands for the tab. Your client-side handler returns this text in a `tool_result` block. The format is a recommendation, so other wording is allowed if your application needs it.